**Product photos straight from the camera inflate a Claude API bill**

An online shop that uploads original camera files so Claude can categorize products pays for every pixel, however simple the picture. The Claude API charges roughly one input token for each 28×28 patch of area, and full-resolution PDFs behave the same way. Shrinking files beforehand to the detail the job requires removes the waste, a step called pre-downscaling. As a starting size, 1280×720 is safe and keeps an image near 1,200 tokens. That figure reflects the current formula, which the Vision docs confirm.